**Auto mode classifier in Claude Code: pushes to public repositories**

The auto mode classifier, which reviews Claude Code actions in your place, blocks pushing secrets or personal or entrusted data to a repository known to be public. It blocks confidential material there too when that material isn't part of the repository's own work. For personal or entrusted data, the one exception is a dotfiles repository's own subject matter. Content from a private repository reaching any public surface is blocked the same way. When visibility isn't established, the classifier doesn't block on that alone and judges the content against its other rules.